**An onboarding screening agent that recommends but does not decide**

When onboarding documents need to be parsed, run through a rules engine, checked for sanctions and PEP matches and reviewed for gaps, Anthropic's `anthropics/financial-services` repository on GitHub offers a managed-agent template for the work. The agent suggests a risk rating, and the decision stays with the compliance officer. This template is the KYC Screener, whose slug is `kyc-screener`.